A developer can supply both sides of a past exchange when calling the Claude Messages API, including replies that Claude never generated. Those handwritten replies take the `assistant` role, as in this Python argument:

```python
messages=[
    {"role": "user", "content": "Hello, Claude"},
    {"role": "assistant", "content": "Hello!"},
    {"role": "user", "content": "Can you describe LLMs to me?"},
]
```

Here "Hello!" sits in an earlier position. The final position is treated differently: developer-written `assistant` text placed there is called a prefill, the start of a response that Claude continues on models that accept it.